**Extracting links from Claude's web search (TypeScript Agent SDK)**

Collecting links from a web search in the TypeScript Agent SDK calls for a type check, because some entries in `results` are plain strings. The others are objects holding `tool_use_id` and `content`, an array of `{ title, url }` items. Next to `results` are `query`, `durationSeconds` and, optionally, `searchCount`. This is the `WebSearchOutput` type, produced by the `WebSearch` tool.

```typescript
type Entry =
  | { tool_use_id: string; content: Array<{ title: string; url: string }> }
  | string;

function urls(results: Entry[]) {
  return results.flatMap((entry) =>
    typeof entry === "string" ? [] : entry.content.map((item) => item.url)
  );
}
```